Developers who maintain an older OAuth app for Claude Platform Linked billing may find a billing scope on it with an `org:` prefix. Linked billing, currently in beta on the Claude API, lets customers cover the Claude usage inside a product through their own Claude organization. If the app's registration predates the introduction of `billing:attribution`, it can hold the earlier scope, which is now deprecated. That earlier scope is named `org:billing_attribution`.